`output_tokens` is a wire-format field name, meaning the snake_case name that the Claude API uses in its JSON. The official Anthropic C# SDK exposes such a field as a property with the same words in PascalCase. The field `output_tokens` therefore appears as `OutputTokens` under `Usage`, and `stop_reason` appears as `StopReason` on the response. Running `strings` over `Anthropic.dll` does not reveal the snake_case spellings, since the DLL stores them in a different way.

```csharp
Console.WriteLine(response.Usage.OutputTokens); // wire field: output_tokens
Console.WriteLine(response.StopReason);         // wire field: stop_reason
```